**`model_context_window_exceeded` stop reason in the Anthropic C# SDK**

`model_context_window_exceeded` is a stop reason, one of the values that report why a response ended. The Anthropic C# SDK added it in version 12.38.0, released on 2026-07-23, where it was the single feature of the release. The value is spelled exactly as follows:

```text
model_context_window_exceeded
```